Smaller changes with fewer extras are possible from Claude Sonnet 5.5 when a team prefers them. By default the model keeps a requested edit near the ask but often supplies tests, docs, and small helper files that match the repository, at any effort level and more so at higher ones. Most teams are likely to be glad of that. For the rest, the fix is one system prompt paragraph, which at `xhigh` and `max` effort cuts those extras and shrinks the overall change:

```text
When the work the user asked for is done and checked, stop and report. Don't add features, tests, files, docs, or refactors that weren't asked for. If you think one would help, mention it at the end instead of doing it.
```